**Decision guide: which Claude Agent SDK for TypeScript option fits the situation**

Five settings solve narrow problems for applications that host a session. Each is listed with the release that added it and its limits.

**Is there nobody to answer permission prompts?** Choose `permissionPrompts: 'none'` (0.3.259). Prompts are denied automatically, and auto mode's classifier stays enabled.

**Should background work outlive an interrupt?** Set `perTaskStopAffordance` (0.3.246). With it, `interrupt()` aborts only the current turn while background agents and workflows keep running. Leave it unset if an interrupt should stop them. With a one-shot string prompt they stop in either case.

**Does the session load many plugins, especially on Windows?** Use `pluginDelivery: 'initialize'` (0.3.261). It passes `plugins` over stdin, so the launch command line does not lengthen with each plugin. The release fixed Windows start failures that occurred with many plugins.

**Does one MCP (Model Context Protocol) server need its own time limit?** If the server is SDK-hosted, give it a `timeout` through `createSdkMcpServer({ timeout })` (0.3.248). That value takes precedence over `MCP_TOOL_TIMEOUT` for the tool calls of that server. The setting was added for SDK-hosted servers specifically.

**Does the host supply its own model prices?** Pass `modelPricing` in the `managedSettings` option (0.3.246). Support was added for hosts that set `CLAUDE_CODE_PROVIDER_MANAGED_BY_HOST`. The host's value is not final, because an admin-managed settings source that sets `modelPricing` still wins. A host that sees costs which do not match its own prices should check whether such a source exists.